**Why two people can send different numbers of messages to Claude**

When one person runs into a usage limit in Claude sooner than a colleague does, the subscription is the first thing to compare. How many messages someone can send varies from plan to plan, so a figure that holds for one account may not hold for another. The six plans in question are Free, Pro, Max, Ultra, Team and Enterprise. Differences in how each person works, such as longer messages or larger attachments, also play a part.